**Our MCP tunnel setup got a 503 this morning. Should I ask an Owner for a fresh setup token, or open a ticket with Anthropic?**

Neither is needed for a 503. Run setup again later with the same token.

For a Claude Enterprise MCP tunnel, your Anthropic account team is the fix for two other setup errors: a 400 for your organization's configuration, and a 403 with `Tunnel management API is not enabled`.

Read the text of a 400 before escalating, because that status has several causes. If it concerns a disabled or revoked customer-managed encryption key, have the key turned on again and then rerun setup.